`DATE_TRUNC` and `TRUNC` are the two ways to truncate a date to a period in Databricks SQL, according to the `sql-queries` skill in the data plugin of Anthropic's knowledge-work-plugins repository. `DATE_TRUNC` takes the period first and the column second, whereas `TRUNC` takes the column first and `'MM'` second. For extracting date parts the skill lists `YEAR`, `MONTH` and `DAYOFWEEK`.

```sql
-- Truncate to period
DATE_TRUNC('MONTH', created_at)
TRUNC(date_column, 'MM')

-- Extract parts
YEAR(created_at), MONTH(created_at)
DAYOFWEEK(created_at)
```